The clinical-trial-protocol skill in Anthropic's anthropics/healthcare repository names two kinds of event that are not unanticipated problems (UPs). The first is an individual serious adverse event (SAE) that is expected and consistent with known risks; the skill says "these are just SAEs, not UPs". The second is a protocol deviation that does not increase risk or affect participant rights. Both exclusions appear in Section 8.4 of the protocol that the skill drafts.